**Q: I'm new to the Zoom Meeting SDK for Web and picked the full-page option. Once I'm in a meeting, how do I find out who the current user is and who else is attending?**

The full-page option is called Client View, and its methods live on the `ZoomMtg` object. The zoom-meeting-sdk-web skill, part of the partner-built Zoom plugin in Anthropic's knowledge-work-plugins repository, lists two calls for this among its common Client View methods:

```javascript
// Get current user info
ZoomMtg.getCurrentUser({
  success: (res) => console.log(res.result.currentUser)
});

// Get all attendees
ZoomMtg.getAttendeeslist({});
```

`getCurrentUser` delivers its answer through a `success` callback, and the user is found at `res.result.currentUser`. The attendee method is spelled `getAttendeeslist` with a lowercase "l" in "list", and the skill shows it called with an empty object.